**Installing a Claude Code plugin without git or npm**

When a plugin is distributed as a zip file served over HTTPS, Claude Code can install it directly, with no git and no npm involved. You may also pin the download with a SHA-256 hash, though pinning isn't required. Claude Code 2.1.224 introduced this install route on August 7, 2026, as a new plugin source whose name is `archive`.